**Handling SQL questions that need several operations**

Some database questions take several operations to answer, for example joining tables, filtering rows and ordering the result. Others depend on careful reading of the schema. For questions like these, it can help to prompt Claude to work through the problem step by step as it builds the query. The name of this technique is chain-of-thought prompting. It appears in the Claude Cookbook's Text to SQL guide, published September 23, 2024, where the Python code calls `claude-sonnet-5-5` on the Claude API and the function `generate_prompt_with_cot(schema, query)` builds the prompt.